# How to control what Claude Code puts on your clipboard

Two global config keys govern copying in Claude Code. Both belong in `~/.claude.json`, and Claude Code ignores them in `settings.json`.

## Make `/copy` take the whole response

By default `copyFullResponse` is `false`. When a response contains code blocks or blockquotes, the `/copy` command then shows a picker where you choose a single block or the full response. If you always want everything, use any one of these routes:

1. Run `/copy` on a response that brings up the picker and select **Always copy full response**, which sets the key to `true` for you.
2. Open `/config` and turn on **Skip the /copy picker**.
3. Add `"copyFullResponse": true` to `~/.claude.json`.

Afterwards `/copy` copies the full response every time and shows no picker.

## Stop mouse selections from replacing the clipboard

The key `copyOnSelect` defaults to `true`. In fullscreen rendering or agent view, finishing a mouse selection copies that text to the clipboard automatically. Set the key to `false` and selecting leaves the clipboard unchanged, so you copy the selection with a keyboard shortcut instead. The `/config` entry is **Copy on select**, which is listed while fullscreen rendering is on.

## Both changes together

```json
{
  "copyFullResponse": true,
  "copyOnSelect": false
}
```

With this file, `/copy` yields the entire response, and highlighting text with the mouse doesn't overwrite what you copied.